**Toggling `async_tools` on a session that already exists**

*Can I update a live Managed Agents session to switch async tools on? And to disable them on a new one, do I send null?*

No to both. On a Claude Managed Agents session, `async_tools`, the setting that lets the agent work while tool calls run, is create-only. No session update turns it on or off, so a different setting requires a new session. Sending `null` returns a 400 error. To get a session without async tools, omit the field, which means `{"type": "disabled"}`. In Python:

```python
session = client.beta.sessions.create(
    agent=AGENT_ID,
    environment_id=ENVIRONMENT_ID,
)
```

That session is created with async tools disabled and stays that way.